**A while back I gave several people a $0 "extra usage" limit, and a few others $1. Will that matter when our Claude Enterprise org leaves Standard and Premium seats?**

It will. Limits set for individual users remain in force after the migration to Claude Enterprise seats, but they measure something broader. On a Standard or Premium seat, a per-user limit counts only usage credits, which your settings label "extra usage." On a usage-based seat, the same limit counts everything that person uses.

The people at $0 will be blocked right after the migration. Those with a very low limit, such as your $1 users, can be blocked soon afterward. Raise those limits beforehand if these users need to keep working.